**I want automation that unlinks any customer whose refresh fails. Any objections?**

Add a check before the unlink. For a Linked billing customer (Claude Platform OAuth, beta), two refresh outcomes point toward linking again: the refresh returned `invalid_grant`, or a failed refresh made you stop refreshing that customer. In both, first rule out a suspension and a cause on your own side. Link the customer again only once those are excluded.

The order matters because relinking a connection with a refresh token means unlinking and then getting a new approval. Billing through the connection is off from the unlink until your new code exchange succeeds, and you should agree on the timing first with an Admin or Billing member of the customer's organization.